**Q: Day 12 of waiting on a change review for our live Sign in with Claude app. If I tweak something else, do I get a fresh clock?**

No. A further change doesn't restart the 14 days. When a change sends a live OAuth app in the Sign in with Claude beta back to review, people can usually keep signing in at first. If Anthropic hasn't approved the change after 14 days, sign-in narrows to test users only, the people on the app's **Test users** list in the Claude Console. The same limit applies if Anthropic declines the change. Editing again on day 12 leaves you with the same two days that you have now.